Jest, a testing framework, was used to build the test suite in version 1.0.0 of the email-agent demo from anthropics/claude-agent-sdk-demos, released on 2025-08-01. The testing work in that version had three parts: unit tests for the functionality of EmailSearcher (the class in the demo's TypeScript implementation), test coverage reporting, and a continuous integration setup.